A developer at a law firm is building a Windows console for remote depositions. A clerk must admit witnesses, manage attendees, share exhibits, send messages, record, and control microphones and cameras.

Each of these maps to a getter on `IMeetingService`, the meeting service of the Zoom Windows Meeting SDK. The Zoom plugin's architecture guide, in Anthropic's knowledge-work-plugins repository, lists them:

- `GetMeetingAudioController()`: audio mute/unmute
- `GetMeetingVideoController()`: video start/stop
- `GetMeetingShareController()`: screen sharing
- `GetMeetingChatController()`: meeting chat
- `GetMeetingParticipantsController()`: participant management
- `GetMeetingRecordingController()`: recording/raw data
- `GetMeetingWaitingRoomController()`: waiting room management

Each getter returns a controller, the object that operates the feature.

```cpp
IMeetingWaitingRoomController* waitingRoomCtrl = meetingService->GetMeetingWaitingRoomController();
IMeetingRecordingController* recordingCtrl = meetingService->GetMeetingRecordingController();
```

After fetching one, he implements its event listener, registers it with `SetEvent`, and calls its methods.